**Reaching formatting controls while writing**

Halfway through a funding proposal, a grant writer selects a phrase and wants the formatting buttons, but he'd rather not reach for the trackpad.

In Claude Docs, F6 or Cmd+F6 (Ctrl+F6 on Windows) gets him there. With text selected, it moves from the text to the formatting toolbar. When the cursor is in a table or a code block, such as his budget table, it moves to the "More actions" button of that table or code block. Escape or Tab brings him back to the text.

One habit from Claude Slides and Claude Design doesn't carry over: in a doc, F6 doesn't work with Shift. Claude Docs is available on Free, Pro, Max, Ultra, Team, and Enterprise plans (on by default for Enterprise on October 15, 2026), and he edits in Claude on the web or Claude Desktop.